A museum's digital team plans to process its whole archive of scanned catalog cards overnight, using Claude to mark the title and date areas on each card. Their draft prompt says only "find the fields," and nobody has yet looked at a box drawn on a real card.

Claude's spatial reasoning has limits, so two habits matter before a large run through the Claude API. First, the prompt should state the coordinate format expected, because accuracy is best when it does. For example, the team can ask for each field's bounding box as `[x1, y1, x2, y2]` (top-left and bottom-right corners) in pixel coordinates.

Second, results should be spot-checked visually before processing at scale. The team draws the returned boxes over a sample of cards and confirms that they enclose the intended fields. Only after that check do they launch the full archive job.